The first message to Claude support matters most when the issue is being reported on behalf of someone else. It should contain three things: the affected person's work email address, any error messages or screenshots, and when the issue started. Supplying all of this at the outset avoids an extra round of questions from Anthropic's support team.